**Choosing a tool for a workbook with many tabs**

Some questions about a spreadsheet can't be answered from a single cell. A total on a summary tab may come from a formula that wraps several other formulas, and those may read values from other tabs. When a person wants Claude's help with that kind of Excel file, the Anthropic product to consider is Claude in Excel, which also goes by the name Claude for Excel.

**When the workbook has nested formulas.** A nested formula is one that contains other formulas or functions inside it, so its result depends on several layers of calculation. Claude in Excel understands these as part of the workbook.

**When tabs depend on one another.** A cross-tab dependency exists when a cell on one tab draws its value from cells on another. Claude in Excel understands the entire workbook, including dependencies that run across multiple tabs, so it suits files whose logic is spread over several sheets.

**What the choice involves.** Claude in Excel is something the user installs. Anyone who plans to use Claude with Excel workbooks this way should expect an installation step first.

**When the person is new to the product.** Claude Academy lists a tutorial called "Getting started with Claude in Excel" among its tutorials. It covers Claude for Excel, it is meant to be watched, and it takes 7 minutes.